A publishing house is planning its next round of staff training and wants to see how editors work with Claude inside documents, slide decks, spreadsheets, and mail. The engineer assigned to it shelved the idea earlier because the team does not ship on beta endpoints.

The Compliance API's local session endpoints, which cover sessions on users' machines, left beta for this case on September 24, 2026. The release covered Claude for Microsoft 365 sessions in Excel, PowerPoint, Word, and Outlook.

Those sessions are recognized by `product_surface`: their values begin with `office_agents`. The engineer should filter with a prefix match, since `office_agents` is the start of the values and an equality test against that string is not the same check. The out-of-beta status announced that day was for these Microsoft 365 sessions, so it should not be assumed for other `product_surface` values.